CodeRabbit's plugin for Claude Code sorts its review output by severity level into three groups. Critical findings cover security issues and bugs. Suggestions cover improvements that could be made to the code. Positive feedback points out the code's strengths. A review started with `/coderabbit:review` therefore reports on what is done well in addition to what is wrong, with each item placed under its severity level.